Migration guides, troubleshooting and edge cases, comprehensive API documentation, extensive walkthroughs and examples, and advanced techniques with detailed patterns should be moved out of a Claude Code plugin skill's SKILL.md. They belong in files that load only as needed, and a single such file can run to 2,000-5,000+ words. Anthropic's plugin-dev plugin, through its skill-development skill, assigns this content to the skill's references/ directory.